**Q: I'm making a three-clip ad with QuickDesign. Can I just write a small action for each clip and stitch them together?**

The QuickDesign skill, in the anthropics/claude-plugins-community repository on GitHub, advises against that. Its narrative-arc reference says a multi-segment video needs a 3-beat storyline (open → reveal → close) planned before any prompt is written. You pick one arc, then write each segment's action line, the sentence describing what the subject does, so that it advances that segment's beat. Three independent micro-actions, the skill says, give Seedance no through-line, and the result is random gestures. Seedance is the video model; QuickDesign's command-line tool offers Seedance 2.0.